**Nightly we run batch inference jobs against Claude on Amazon Bedrock, and by day we serve live requests. Can both be tied to user profiles?**

Only the live requests can. Leave the user profile ID out of batch inference jobs. Those jobs then aren't attributed to an end customer, which is true of any request sent without the ID.

For the daytime traffic, user profiles work on Claude in Amazon Bedrock (`bedrock-mantle`). On Claude on Amazon Bedrock (`bedrock-runtime`), they work with `Converse`, `InvokeModel` and the Messages API, and streaming is covered too. Send the ID in the request body on those calls. One model is excluded: omit the ID for Claude Opus 4.1, because a request to it that includes the ID can fail with a `400`.